**Older models go in the bargain bin, right? I was going to use legacy Claude Fable 5.1 to keep costs down.**

That would raise your costs. Claude Fable 5.1 has a higher base price than every current model in this comparison. Prices are input / output per million tokens (MTok):

| Model | Base price / MTok |
| :-- | :-- |
| Claude Fable 5.1 (legacy) | $10 / $50 |
| Claude Fable 5.2 | $8 / $40 |
| Claude Opus 5.6 | $4 / $20 |
| Claude Sonnet 5.6 | $2 / $10 |
| Claude Haiku 5.5 | From $0.10 / $0.50 |

The extra money does not buy more room, because all five have a 1M-token context window and a 128K max output. The Haiku 5.5 figure is a starting price.